A skill in the claude-for-manufacturing plugin that updates a Quality Register row must begin by reading the row as it already stands, and must write back every field that belongs to someone else. The quality register record contract sets this rule because an update does not change individual fields in place; it rewrites the entire row. The underlying cause is the storage call: the row is a document in `ArtifactData`, and `ArtifactData` `set` replaces the whole document each time.